The non-lawyer gate is a rule in `/invention-intake`, a skill in the ip-legal plugin of Anthropic's claude-for-legal GitHub repository. The skill runs a first-pass screen on an invention disclosure and writes the result as an invention screen memo. Under the gate, the skill instructs Claude to end that memo with a fixed notice whenever the user's role is non-lawyer. The condition holds in both cases: a non-lawyer with attorney access and a non-lawyer without it each receive the closing notice.